`user.define_outcome` and `user.message` are alternative ways to kick off a Claude Managed Agents session, and only one of them is sent for the kickoff, never both. `user.message` delivers message content to the agent. `user.define_outcome` describes a deliverable and supplies a rubric that the harness grades each iteration against. In the TypeScript SDK, either event goes through the beta method `client.beta.sessions.events.send`.